**`unable to unlink old` in Claude Code's Bash sandbox**

`unable to unlink old` is a Git message that appears when Claude Code's Bash sandboxing blocks Git from replacing a file during a merge or checkout, for example a file at a protected path. Git can still switch branches while leaving that file unchanged. Recover in a terminal outside Claude Code by checking for partially updated files and for stashed changes:

```bash
git status
git stash list
```

Then complete the merge or checkout in that same terminal.